Reporting "no email data" is the wrong response when Mailchimp calls fail on an expired login or authorization error, since the real problem is the connection. The right one is an appendix line telling the owner to re-authorize in Connectors and rerun, with the rest of the report finished minus the email views. That line is skipped when the failure traces to the plugin's registration, manifest key `small-business:intuit-mailchimp`, and the owner's own Mailchimp entry works; Claude then uses that entry. These instructions come from growth-pulse, a skill in Anthropic's Small Business plugin.